**Decision guide: who holds the conversation on an AgentPhone call?**

AgentPhone, a connector in the Claude marketplace that gives AI agents a phone line, offers two ways to run a voice call. The choice turns on what conducts the conversation.

**Choose the built-in AI** if you want AgentPhone to supply the speaker. In this mode, the call is placed with a built-in AI that holds the conversation.

**Choose your own webhook** if you want to drive the call yourself. A webhook is a web address you operate that a service sends events to. The connector lists three tools for webhooks: `get_webhook`, `delete_webhook` and `list_webhook_deliveries`.

**Tools for placing and reviewing calls.** The call tools include `make_call` and `make_conversation_call`, together with `get_call` and `list_calls`. AgentPhone's calls capability also includes full transcripts.

**A related decision: the agent itself.** AgentPhone lets you create agents that each have four things of their own:

- a number
- a voice
- a greeting
- a behavior

To build one, use `create_agent`, and consult `list_voices` when picking the voice. The tools `get_agent` and `list_agents` cover existing agents, and `delete_agent` removes one.

As an example, someone who wants an agent with a particular voice and greeting, and who has no webhook, would create the agent and rely on the built-in AI. Someone who already runs a webhook and wants it in charge of the call would take the second route.